A freelance developer, Ivo, showed a client a working chat prototype, and the client replied, "Great, can it go live on Friday?" Ivo needs a clear list of the remaining work so he can write an honest estimate.

His prototype is the Simple Chat App from anthropics/claude-agent-sdk-demos, an example built on the Claude Agent SDK for demonstration purposes. It comes with four production considerations:

1. **Isolate the Agent SDK** in a separate container or service, because the agent has access to tools like Bash, file system operations and web requests.
2. **Persistent storage:** replace the in-memory `ChatStore` with a database, since all chats are lost on server restart.
3. **Transcript syncing:** persist and restore the SDK's conversation transcripts so Agent Sessions survive restarts.
4. **Authentication:** add user authentication and authorization, because currently anyone can access any chat.

Ivo can price each of the four as a line item.